# Why an EFS bucket on Amazon S3 outlives its last workspace

Taking a bucket off a workspace is one step in a longer process. In Enterprise Frontier Safeguards (EFS), a beta offering, customer-owned storage places a workspace's data in your Amazon S3 bucket, and duties toward that bucket begin before the change and continue after it.

The first duty concerns the workspace's open Safety Cases, which you answer with a response file. Respond to each one and wait until it closes before you change or remove the bucket. In the opposite order, Anthropic might not read the response file.

Once no workspace uses the bucket, the Claude Console lists it as **Draining** under **Storage destinations** on the Data retention page. During this state, leave the bucket, its versioning, its lifecycle rules, its KMS key and its IAM roles as they are.

Waiting doesn't change the status. There are two exits: delete the storage destination, or select the bucket for a workspace again. If the delete isn't possible, talk to your Anthropic account team before you take away Anthropic's access. Claude Platform on AWS closes the first exit for any destination that a workspace has used, so the bucket continues to show as **Draining**, and customers there should plan to keep both the bucket and the access.

The end point is the same whether you moved to another bucket or stopped using your own. Keep the old bucket and Anthropic's access until two things are true: all its contents are past the retention period, and **Storage destinations** no longer lists it. Some objects still stay in the bucket after that.